**Deciding a connector request (Anthropic TypeScript SDK, beta)**

Accepting or rejecting one of an organization's connector requests is a POST to a sub-path of /v1/organizations/connector_requests/{directory_connector_id}. Acceptance goes to `/approve` and rejection goes to `/deny`. Whichever outcome is chosen, the Anthropic TypeScript SDK returns a `BetaConnectorRequest`. Pass the directory connector ID and a params object to `client.beta.organization.connectorRequests.approve` for a yes, or to `client.beta.organization.connectorRequests.deny` for a no; both live in the beta namespace.

```ts
const decided = accept
  ? await client.beta.organization.connectorRequests.approve(directoryConnectorID, { ...params })
  : await client.beta.organization.connectorRequests.deny(directoryConnectorID, { ...params });
```